**The `close` handler in the Zoom plugin's error-handling example**

The error-handling example in the WebSocket connection reference of the partner-built Zoom plugin (anthropics/knowledge-work-plugins) switches on the close code. Code 1000 is only logged. Codes 1001 and 1006 schedule a reconnect, 1008 counts as an auth error and refreshes the token, and every other code is logged as unexpected before a reconnect is scheduled.

```javascript
ws.on('close', (code, reason) => {
  switch (code) {
    case 1000:
      console.log('Connection closed normally');
      break;
    case 1001:
    case 1006:
      console.log('Connection lost, reconnecting...');
      scheduleReconnect();
      break;
    case 1008:
      console.log('Auth error - refreshing token');
      refreshTokenAndReconnect();
      break;
    default:
      console.log(`Unexpected close: ${code} - ${reason}`);
      scheduleReconnect();
  }
});
```